Noor supports field technicians at a telecom installer, several of whom own plugins that sync from Git. Her monitoring script calls the Plugins API, takes the newest version, and reports it as live. One technician pushed a fix, saw it marked live, and still got the old behaviour.

A change dated January 7, 2027 can explain this. Git-synced updates to member-owned plugins became able to wait for their content scan while the member keeps the version they already have. The newest version and the served version, the one the member actually has, can therefore differ. The change reaches organizations gradually, so another organization may not see it yet.

Noor has two assumptions to update in her Plugins API code: treating the newest version as served, and looking for failed updates in the plugin's scan result.